**Why a generated chart never comes back**

A developer building a sales dashboard asks Claude to plot monthly revenue. Claude reports that the chart was saved, yet the response holds nothing to download.

The explanation lies in how the code execution tool on the Claude API captures files. This tool runs Claude's commands in a sandboxed container. Every call to its shell sub-tool, `bash_code_execution`, receives a fresh, empty directory that the command reaches as `$OUTPUT_DIR`. Once the command finishes, the files sitting at the top level of that directory are captured. Each one shows up as a `file_id` entry in the `content` list of the result, and the Files API downloads it by that ID.

A chart saved to another path, such as `/tmp`, remains in the container and isn't returned. The developer should have Claude place the chart directly in `$OUTPUT_DIR`.